**A stream from Claude began normally, stalled, and then errored about five minutes later. Bug in the PHP library?**

That is the default behavior. Once a stream opened by the Anthropic PHP SDK has started, it fails after 5 minutes with no data. The limit is controlled by the `streamIdleTimeout` request option, which takes a number of seconds. This client tolerates two minutes of silence:

```php
use Anthropic\RequestOptions;

$client = new Client(requestOptions: RequestOptions::with(streamIdleTimeout: 120));
```

Set on the client like this, the value is the default for all requests. To change it for one request, pass the same option through that call's `requestOptions:` argument.